**I reused my encryption-key script to map a failing `estrg_` ID to Claude API workspaces, and nothing matches. Why?**

Your script probably compares against `external_key_id`, which holds the IDs of customer-managed encryption keys. An ID that starts with `estrg_` names a customer-owned storage bucket, and those are recorded elsewhere.

1. List your workspaces with `include_default=true`, sending the `anthropic-beta: efs-2026-10-01` header and using an Admin API key or an `org:admin` token.
2. In each workspace, look at the `external_storage_id` fields under `inference_data_privacy`.
3. Keep the workspaces where one of those fields equals the bucket's ID.

Those are the workspaces the failure affects. The lookup is necessary because the `external_storage.failed` organization webhook event (beta) gives the bucket in `data.id` but doesn't say which workspaces use it.